**My plan before a user's coffee break: repeat the last request with nothing added, but marked 1-hour, so the cache survives. Sound?**

That trick fails, although it looks successful at first. Anthropic tried it on October 21, 2026, on the Messages API with Claude Fable 5.1, Claude Opus 5.5, Claude Sonnet 5.5 and Claude Haiku 5.5. A 1-hour request that added no new content read the existing 5-minute prompt cache entries in 31 of 31 trials, but those entries were not extended to an hour. When the same request was sent 8 minutes later, it read nothing, 12 times out of 12. A cache read on the repeated request is therefore no evidence that the entries now last an hour.